The beta header `output-300k-2026-03-24` allows Claude Haiku 5.5 to generate as many as 300k output tokens. The larger ceiling is a beta feature and belongs to the Message Batches API. On the synchronous Messages API, the maximum output for `claude-haiku-5-5` is 128K tokens. The exact header value to send is:

```
output-300k-2026-03-24
```